**Decision guide: matching the statistic to the data**

The statistical-analysis skill in Anthropic's Data Analyst plugin ties its choices of center, spread and outlier test to the kind of data at hand.

**If the data is normal or symmetric:** use the mean for a symmetric distribution with no outliers, where it is the most efficient estimator. For normally distributed data, measure spread with standard deviation and find outliers with the z-score method, which flags values more than 3 standard deviations from the mean.

```python
z_scores = (df['value'] - df['value'].mean()) / df['value'].std()
outliers = df[abs(z_scores) > 3]
```

**If the data is skewed:** use the median, and measure spread with the interquartile range (IQR, the distance from p25 to p75). Both are robust to outliers. The IQR outlier method is robust to non-normal distributions.

```python
Q1 = df['value'].quantile(0.25)
Q3 = df['value'].quantile(0.75)
IQR = Q3 - Q1
lower_bound = Q1 - 1.5 * IQR
upper_bound = Q3 + 1.5 * IQR
outliers = df[(df['value'] < lower_bound) | (df['value'] > upper_bound)]
```

**If it is highly skewed with outliers,** as revenue per user is: report median and mean both, because their gap reveals the skew.

**If it is categorical or ordinal:** use the mode, the only choice for non-numeric data.

**If metrics on different scales must be compared for variability:** use the coefficient of variation, StdDev / Mean.

**If a quick sense of extent is enough:** use the range, max minus min, remembering its sensitivity to outliers.

**If the simplest outlier test is wanted:** the percentile method flags anything below the 0.01 quantile or above the 0.99 quantile.